**Agent hook responses and limits in Claude Code**

Agent hooks (`type: "agent"`), an experimental Claude Code hook type that spawns a subagent to verify a condition, report their decision in the `"ok"` / `"reason"` response format. The subagent can run for up to 50 tool-use turns. One field from prompt hooks doesn't carry over: `impossible`, which a prompt hook on `Stop` or `SubagentStop` sets to mark a condition as one that can never be satisfied, is not supported by agent hooks. Behavior and configuration may change, and command hooks are preferred in production.